**`skip_reason` in Claude Code's `retention_sweep` event**

`skip_reason` is an attribute of `retention_sweep`, the OpenTelemetry event that Claude Code emits for the retention sweep, its cleanup of local files past the period set by `cleanupPeriodDays`. The attribute gives the cause when Claude Code has paused the sweep. A paused sweep is identified by the event's `result` attribute, which has the value `"skipped"` in that case.